A customer who writes "wish I could", "any plans to" or "would be great if" is probably asking for a capability that doesn't exist, which is a Feature request. Someone asking "where is" or "how do I", or how to configure something, needs guidance on the product and falls under How-to. Words like crash, broken, error or not working suggest incorrect or unexpected product behavior, labeled Bug. These definitions and signal words come from the ticket-triage skill in Anthropic's customer-support plugin.